**`ip_allowlist_too_many_changes`. I'm replacing 300 ranges with 300 others. How is that over 450?**

Every added range and every removed range counts as one change, so your request makes 600. The Claude Admin API's IP allowlist endpoints (beta, `admin-ip-allowlist-2026-10-22`) accept 450 per request.

Split the work. Read the list, pick up to 450 changes toward your target, and send the full list with them applied. Build the next write from that response, and repeat until you match the target. Put new ranges in before taking out those they replace.

Each list you save on the way goes live, so your own address must be in all of them. If the list is already full at 1,000 ranges, old and new can't coexist. Free space first by removing unused ranges or merging several into one broader range.